**Decision guide: does a Gusto write add, replace or duplicate?**

Gusto's two write tools treat existing data in opposite ways, according to the connector notes in Anthropic's small-business plugin.

**Are payroll values changing?** Use `update_payroll`, which replaces. `hours: "45"` leaves the line at 45 whatever it held before, and employees or lines that are omitted stay untouched. Claude is told to call `get_payroll` first every time, derive the total from the current value, and show it as "40 → 45" before calling. The tool cannot submit; `run_payroll` does that, and the plugin never calls it.

**Is time being recorded?** Use `record_time`, which adds by default (`on_existing` is `add`). Every call needs `company_uuid`, `company_member_uuid` from `list_time_records` (not an employee uuid), an IANA `timezone`, and `shift_started_at` and `shift_ended_at` as past ISO8601 times with an explicit UTC offset.

- *New entry:* keep `add`. On native tracking, a worker with several jobs triggers an `ambiguous_job` refusal until one is chosen.
- *Correction:* pass `update` plus `shift_id`, otherwise the hours land twice. Native tracking uses the id under `shifts` and also requires `job_uuid`. Third-party tracking uses the timesheet's top-level id and refuses the nested entry id.
- *Contractor:* leave `job_uuid` out.

**Did the time entry go through?** The native response does not show the resulting hours, so re-read `list_time_records`. For a contractor, hours with blank clock times mean that the write succeeded, and it must not be repeated.